Two volunteers at a search-and-rescue group built the same Kotlin weather program, Ingrid on a Mac and Kofi on Windows. Both have a `weather-all.jar` and need Claude's desktop app to start it, but Ingrid's path makes no sense on Kofi's machine.

The file is the shadow JAR of the Kotlin Model Context Protocol (MCP) weather server, and Claude for Desktop launches it from an entry in `claude_desktop_config.json`. On macOS or Linux, Ingrid gives the absolute path to the JAR:

```json
{
  "mcpServers": {
    "weather": {
      "command": "java",
      "args": [
        "-jar",
        "/ABSOLUTE/PATH/TO/PARENT/FOLDER/weather/build/libs/weather-all.jar"
      ]
    }
  }
}
```

Kofi's Windows entry has the same shape, with escaped backslashes in the path:

```json
{
  "mcpServers": {
    "weather": {
      "command": "java",
      "args": [
        "-jar",
        "C:\\PATH\\TO\\PARENT\\FOLDER\\weather\\build\\libs\\weather-all.jar"
      ]
    }
  }
}
```

Each substitutes the real folder, saves and restarts the app. The server uses MCP protocol version 2025-11-25, and clients supporting only 2026-07-28 cannot connect to it.